**How little an eval runner has to calculate**

Aggregate stats, cross-round tables and dollar figures are absent from what an eval runner writes when a Claude-powered app is tuned through `/claude-api hillclimb`. For each case the runner logs raw values into `results.jsonl`:

```json
{ "prompt_id": "case_17", "rep": 0,
  "grade": {"pass": 1},
  "model": "claude-opus-5-6",
  "usage": {"input_tokens": 1200, "output_tokens": 480} }
```

Those rows are the input for everything derived. Aggregates get recomputed from them, `trajectory/scores.tsv` (per-case mean scores by round) is generated from them, and `cost_usd` is worked out by the full viewer. The component responsible for the aggregates and the table is the report builder.